**If our corporate launcher breaks, I assume Claude Code just falls back to starting its processes normally so people can keep working?**

It doesn't fall back. When the launcher set by `CLAUDE_CODE_PROCESS_WRAPPER` (Claude Code v2.1.208 or later) or the `processWrapper` setting (v2.1.210 or later) can't run, Claude Code refuses to start the process instead of starting it unwrapped. The same applies when the configured value can't be used: the affected process doesn't start, and Claude Code reports the reason.

Windows is the exception. The launcher mechanism depends on `exec`, which Windows doesn't support, so the variable is ignored there. Every process starts unwrapped and keeps working, and the only signal is a warning in the debug log.